**Whom the built-in browser's site policy restricts**

The site policy, set with `builtinBrowserDefaultDomainPolicy` and its allowed and blocked lists, restricts Claude and not the user in the built-in browser of Claude Desktop on third-party (3P). A user can type the address of a blocked site and the page opens. The pane then displays the banner "This site is blocked by your organization's policy", and Claude's tools stay off on that page. When the policy is `block`, frames there load only from the page's own site and from allowed sites, so parts of the page can be missing.